Back in June, Rafael bookmarked an announcement about an allowance for people building agents with Claude. Now that he has time to write a support-ticket agent, he is searching his Ultra plan's settings for it and finds a differently named offer.

The two are not the same. The Agent SDK credit announced in June isn't available. What Max, Ultra, and Team plans include is the monthly API credit for the Claude Platform, which covers the Claude API, Claude Managed Agents, and the Claude Agent SDK. It is claimed into a Claude Console organization: as the Ultra subscriber, Rafael opens Settings > Billing on claude.ai, selects "Link organization" in the API credits section, and chooses or creates an organization. His Agent SDK runs use the credit when he runs them with an API key from that organization.